**What teammates can reveal about an Agent Skill**

Does the Skill activate when a colleague expects it to, and are its instructions clear? An author working alone tests an Agent Skill only through personal habits, which can leave gaps. Handing the Skill to teammates, watching their usage and asking about activation, clarity and missing content brings those gaps to light. The author then folds the answers into the Skill. Anthropic's authoring guidance lists this practice as gathering team feedback.